**Posting Claude's review as a pull request comment**

Two conditions must hold before the Claude Code Base Action's review example comments on a pull request. First, the Claude step must have succeeded, checked with `steps.code-review.outputs.conclusion == 'success'`. Second, the script must have found review text, held in its `review` variable, after JSON-parsing the execution log at `steps.code-review.outputs.execution_file`. It then makes the call below, from a follow-up step built on `actions/github-script@v7`.

```js
if (review) {
  github.rest.issues.createComment({
    issue_number: context.issue.number,
    owner: context.repo.owner,
    repo: context.repo.repo,
    body: "## Claude Code Review\n\n" + review + "\n\n*Generated by Claude Code*"
  });
}
```